**Showing that a subagent is waiting on a rate-limit retry**

A subagent sometimes has to wait out an API rate-limit retry, and a client may want to display that state to its user. The Claude Agent SDK for TypeScript provided data for such a display in release 0.3.214. It arrives on `tool_progress` messages, which gained two optional fields in that version: `subagent_retry` and `subagent_type`.